"Skill 4: Parameter Fixation Strategy" is a reference file of the scientific-problem-selection skill, which ships in the Bio-Research plugin in Anthropic's knowledge-work-plugins GitHub repository. The file sits at `bio-research/skills/scientific-problem-selection/references/04-parameter-strategy.md`. It helps scientists decide strategically which parameters of a research project to fix and which to keep flexible. Parameters here are the choices that define a project, such as the system studied, the question asked and the method used.